The data retention exemption builds on Legacy zero data retention (Legacy ZDR) that an organization holds beforehand, and it never switches Legacy ZDR on. What it adds is permission to use supported Covered Models, the models that require data retention, under Legacy ZDR. Its coverage stops at organizations that are for internal use and have HIPAA readiness turned off. An exemption that comes from the Enterprise Frontier Safeguards (beta) application has one more gap: Cyber Verification Program requests fall outside it.